An engineering lead is writing an internal explainer on how Claude Code behaves in auto mode when it hands part of a job to a helper agent. His draft says the helper's final message is checked after it has finished. A teammate tells him that is out of date.

The teammate is right. Claude Code 2.1.271 (September 14, 2026) changed how a subagent, the helper agent that another agent calls, returns its result in auto mode. The subagent reports back to its caller through a dedicated hand-back call, and the safety classifier reviews that call. Before this version, the subagent's last message was reviewed after the fact.

His explainer should describe the hand-back call as the point of review, state that it applies to auto mode, and date it to version 2.1.271.